Linking a recurring analysis to its prior versions supports trend comparison, and a re-run on updated data should come with a record of what changed and why. The analyst should also write down the date of the data snapshot and keep queries and code in git or a shared docs system. These four habits are the version control recommendations in `/validate-data`, a skill included in Anthropic's Data Analyst plugin.